**Prompt Review: Three Financial Requests to Claude, Rewritten**

The standard for this review is that a financial analysis prompt to Claude should contain company tickers, exact metric names, specific time periods and the desired output format. Claude can reach vast amounts of data through integrations such as Daloopa, and without such instructions it may return more than needed or miss critical metrics.

**Draft 1:** "Claude, please Analyze Microsoft"

*Comment:* Nothing tells Claude whether valuation metrics, operational performance or competitive positioning is wanted, so it could retrieve hundreds of data points across multiple years.

*Rewrite:* "Using Daloopa, retrieve Microsoft's (MSFT) revenue, operating margin, and free cash flow for Q1 2023 through Q4 2024, then calculate year-over-year growth rates." Data source, ticker, metrics, period and calculation are all named.

**Draft 2:** "Pull all financial data for Tesla, Ford, and GM"

*Comment:* The companies are named, but "all" could bring back thousands of data points, irrelevant metrics among them.

*Rewrite:* "For Tesla (TSLA), Ford (F), and GM, retrieve only automotive revenue and gross margins for the last 4 quarters to compare operational efficiency." This version states the metrics, the period and the purpose.

**Draft 3:** "Get all available historical data for the entire S&P 500"

*Comment:* The sheer volume makes this likely to fail or to produce unusable results.

*Rewrite:* "Retrieve the last 8 quarters of revenue and EBITDA margin for these 5 software companies: CRM, NOW, WDAY, TEAM, and ZM." A peer group, meaning a small set of comparable companies, replaces the whole index, and both the metrics and the time frame are defined. EBITDA margin is earnings before interest, taxes, depreciation and amortization as a share of revenue.